The Plugins API for Claude Enterprise organizations does not report deletions. A deleted plugin is simply absent from the next result of `GET /v1/organizations/plugins`. The Compliance API Activity Feed does not cover every removal either: no per-plugin event is emitted when a plugin is removed by a Git synchronization, by deleting its marketplace, or by deleting a member's account or the organization. Re-list the full inventory periodically to catch removals.